**I heard one of Anthropic's customers praised getting direct access to its researchers. Is that right?**

Yes. Nhung Ho, a Vice President of AI quoted on Anthropic's customer support solutions page, said: "Anthropic provides exceptional support, giving us direct access to expert researchers who help us get the most out of Claude." Ho also credited the close partnership with Anthropic as instrumental in pushing output quality for the company's customers. The quote is an account of one customer's working relationship with Anthropic, and its subject is the help that company received from Anthropic's researchers in using Claude.